# Variations on one request: what to change in an MCP connector call

The MCP connector (beta) lets a Messages API request reach remote Model Context Protocol (MCP) servers. The basic Python call serves as a template:

```python
client = anthropic.Anthropic()

response = client.beta.messages.create(
    model="claude-opus-5-6",
    max_tokens=1000,
    messages=[{"role": "user", "content": "What tools do you have available?"}],
    mcp_servers=[
        {
            "type": "url",
            "url": "https://example-server.modelcontextprotocol.io/sse",
            "name": "example-mcp",
            "authorization_token": "YOUR_TOKEN",
        }
    ],
    tools=[{"type": "mcp_toolset", "mcp_server_name": "example-mcp"}],
    betas=["mcp-client-2025-11-20"],
)
```

**Variation 1: the application is still on a 4-series model.** Edit `model`. Six Claude 4-series IDs support the connector. The four Opus models are `claude-opus-4-5-20251101`, `claude-opus-4-6`, `claude-opus-4-7` and `claude-opus-4-8`. The other two are `claude-sonnet-4-6` and `claude-haiku-4-5-20251001`.

**Variation 2: Claude should see fewer tools.** Edit the entry in `tools`. As written, the `mcp_toolset` carries nothing but its type and the server name, which enables all tools of `example-mcp` with default configuration. The toolset is also the place to allowlist the few tools that the application wants, to denylist the ones that it doesn't, or to apply custom settings to an individual tool.

**Variation 3: the project's older code has another beta string.** Look at `betas`. The template sends `mcp-client-2025-11-20`, and the feature's metadata gives `mcp-client-2026-11-21` as the beta header. A third string, `mcp-client-2025-04-04`, identifies the previous version of the feature, which is deprecated.

The three edits touch three different arguments: `model`, `tools` and `betas`.